**Add next to Folder: attaching a merged duplicate's folder**

**Add**, next to **Folder** on a project's page in Claude Desktop on third-party (3P), lets you attach a merged duplicate's folder yourself. It is needed when a merge didn't add the folder, as on versions before 20.10192.0. Open the existing project's page, click **Add**, and select the duplicate's folder under **Recent**. If the menu shows **Choose a folder** where **Recent** would be, select **Choose a folder** first. When the duplicate's folder isn't listed at all, use **Choose a different folder**.